The error logger in a ferry operator's onboard help app crashed mid-crossing, at the very moment the connection failed. It had tried to read a header from a response that never arrived.

Errors from the Anthropic TypeScript SDK carry two properties for this. On a subclass of `Anthropic.APIError`, `status` holds the HTTP status and `headers` holds the response headers, provided the Claude API answered. If there was no response, as with a failed connection, both are `undefined`. Optional chaining keeps the logger safe:

```typescript
try {
  await client.messages.create(params);
} catch (err) {
  if (err instanceof Anthropic.APIError) {
    console.log(err.status, err.headers?.get("retry-after"));
  }
}
```

An `undefined` status also gives the app a simple test: it can show passengers a "no connection" notice in that case and a different message when the API returned a 4xx or 5xx response.